Kofi must brief his leadership on bringing Claude into Slack and wants to see how another organization reasoned through it.

Claude Academy's worked example is Pluto, four months into its Claude Enterprise rollout, weighing Claude Tag (in beta on the Team and Enterprise plans). Pluto ran three questions. On who gets it, Pluto chose the units whose work already runs in Slack threads. On what it carries, the spend owner set Claude Tag's own limits, organization-wide and per channel, alongside the existing caps.

On whether it moves risk, Pluto answered yes: as the beta stands, Claude carries the channel's access no matter who is talking to it. Pluto kept the default that blocks Claude in channels with a guest present and kept Claude Tag off for Payments & Trust, its regulated group. The risk owner signed the choice.